City council meetings run four hours, and a local news app turns each transcript into a detailed digest. Its top-tier model is slow and costly for that much text. Its budget model writes quickly but buries the important votes under procedural chatter.

Deciding what matters is a planning job, while writing the digest is bulk output. The Claude API advisor tool (beta) divides work along that line. The faster, lower-cost executor model does most of the token generation, and the higher-intelligence advisor model is consulted for planning. The executor is the request's top-level `model`, and the advisor goes in the tool definition:

```json
{
  "model": "claude-haiku-4-5",
  "tools": [
    {"type": "advisor_20260301", "name": "advisor", "model": "claude-opus-4-8"}
  ]
}
```

Other request fields are omitted. The advisor must be at least as capable as the executor, and an invalid pair returns `400 invalid_request_error`.